Two tickets land in a journaling app's queue on the same day. One writer is closing their account. The other wants their details erased but intends to keep using the daily prompts. The developer has a single removal script for both.

Both cases call for deleting a Claude Platform user profile, the record created for each end customer, with `DELETE /v1/user_profiles/{id}`. The steps around the delete differ.

For the writer who leaves, the app stops sending the user profile's ID on their requests, and then deletes the profile.

For the writer who stays, the app creates a new user profile, switches their requests to the new ID, and only then deletes the old profile. If the app offers that writer zero data retention (ZDR), the developer first checks the rules on replacing a user profile.

A delete can't be undone. If a profile is attached to a workspace, the API refuses the delete with a `400` until that workspace is archived.